**I assumed Claude's Datadog connector was only for looking things up. Is finding problems as far as it goes?**

It is described as going further than that. According to its listing on Claude's marketplace, the Datadog connector does let you ask questions about your production applications, which is the lookup use you have in mind. The same listing also says you can "Identify, visualize, and remediate issues in your critical services." Those are three separate activities: spotting the issue, seeing it visualized, and remediating it, meaning fixing it. So the stated scope runs from asking questions about production through to acting on problems in the services that matter most to you.